Moving Tasks from an extension into the core Model Context Protocol (MCP), specifying events through SEP-3415 (the Events Extension), and producing a reference implementation in Tier-1 SDKs are three efforts that share one owner. They make up the full list of active work items in the charter of the MCP Tasks and Events Working Group. That group develops Tasks, MCP's foundation for durable asynchronous execution, and defines how servers proactively notify clients of state changes.